**Q: Someone on my team keeps saying "dynamic workflows" in connection with Claude Managed Agents. What is that, in plain terms?**

It's a beta capability for jobs made of many pieces, such as cross-checking a large number of sources or reviewing hundreds of documents. The agent writes a *workflow*, which is a program that runs many agents in phases and merges what they return. The server executes that program in the background, and the execution is called a *workflow run*. Meanwhile, the agent that wrote it can continue working or end its turn. Because a run's agents can work simultaneously, a long job can finish sooner than it would with a single agent handling the pieces one after another. Dynamic workflows need the `multiagent_20261001` type, which isn't available on Amazon Bedrock.